Before an upload ever fails, it helps to know how your API key is recorded on the things it creates in Claude Platform's Plugins API. Open a plugin or version that the key uploaded earlier and note the `api_key_id` shown there. After a `5xx` or a lost response, look for the same ID on the candidate. It counts as yours when its `created_by` field is an `api_actor` with that ID, with `release_notes` as an added test for shared keys.